**Aren't plugin skills fixed? /start in Claude Cowork is close to what I want, but I figured I have to take it as shipped.**

They aren't fixed. A plugin skill such as `/start`, from the Productivity plugin, is a starting point that you can customize with your own practices and expertise. You can also save the work you've done in a task as a skill of your own. Either route starts with a request to Claude in the task:

```
Make what we've done in this task so far into a skill, or edit the /start skill with my feedback.
```

It takes a few minutes of conversation, and from then on the skill runs with your standards.